**Why a replayed assistant turn can be rejected after a fallback hop**

Two edits to a returned assistant turn can get a beta Messages API request rejected. One is deleting the marker that separates thinking produced before a fallback hop from thinking produced after it, which fuses two runs into a span the server is unable to validate. The other is relocating that marker inside a single thinking run. The marker is the `fallback` content block, and it belongs in its original position whenever the turn is resent to `POST /v1/messages`. Thinking validation is unaffected by where it sits when its neighbors are non-thinking blocks.